# One attachment, two requests

A marketing agency's developer counts incoming calls to report how many documents were screened, and denies apparent repeats as duplicates. The totals run high, and some ordinary attachments get refused on their second pass.

Those calls are Inference hooks file frames, which file checks (beta) send to a Claude Enterprise organization's AI security server for an allow or deny verdict. Frames don't correspond one-to-one with files. A single file can arrive in several frames, each carrying its own `request_id` and needing its own verdict. A document that a member attaches in a chat or a project can produce two frames, and nothing links them. Uploading the same file again creates another new frame.

The developer should drop the repeat rule and stop reporting frame counts as file counts. Each verdict should rest only on what the frame holds, so the same file always gets the same answer.